**Q: I'd love to show coworkers the assistant-ui Managed Agents demo. It's fine to just tunnel my dev server to a public URL, right?**

Not as it ships. The quickstart in anthropics/claude-quickstarts has no auth, and its `npm run dev` script passes `--hostname localhost` so the dev server binds to localhost only. Its setup guide says not to tunnel it to the public internet without first adding real authentication and per-user session scoping.

For the scoping, the guide suggests putting a user id in the session's `metadata` and checking it in `ownedSession()`. That function, in `lib/owned-session.ts`, is the gate every session-touching route goes through before it acts on a session ID sent by the browser.